**Test plan: refusals in a Resumable Messages client**

*Scope.* The client calls the Claude API with Resumable Messages (beta, header `resumption-2026-10-08`), where a paused turn continues through a resuming request. It resumes every pause in its own loop. These tests use recorded responses to check the client's cost ledger.

*Model fixtures.* The client uses only Opus, Sonnet and Haiku models, so fixtures name IDs that support the feature: `claude-haiku-5-5`; `claude-sonnet-5`, `claude-sonnet-5-5` and `claude-sonnet-5-6`; `claude-opus-4-8`, `claude-opus-5`, `claude-opus-5-5` and `claude-opus-5-6`.

**Case 1: refused after the replay starts.** A resuming request is refused once the API has begun replaying the incomplete block, meaning the block left unfinished at the pause. Expected: the ledger charges the request's input plus any new output, at the rates for a refusal partway through the response.

**Case 2: another refusal category.** Repeat case 1 with a different category. Expected: the same rates, since the category doesn't change them.

**Case 3: takeover.** Another model takes over the refused turn and starts the refused text again. Expected: two output charges, because the output of both models is billed.

**Case 4: the spending stop.** Feed in a sequence of pauses that includes the refused request. Expected: the client adds up the `usage` of the turn's requests and sends no further resuming request once the total reaches the limit we chose for the turn.

**Case 5: automatic resumption.** For the build in which the SDK resumes automatically, assert that the SDK's limit on resuming requests is set.